**`metadata` in Claude Code skill frontmatter**

`metadata` is a free-form YAML map in a skill's `SKILL.md` frontmatter for your own key-value data, such as entitlement or catalog fields. Your own tooling reads it from the file. Claude Code doesn't act on the contents, and it drops the value if it isn't a map. Don't reuse frontmatter field names such as `paths` as keys inside it.

```yaml
---
name: my-skill
description: What this skill does
metadata:
  catalog: internal-tools
  entitlement: standard
---
```